**The `/fire` endpoint and the routines name**

The `/fire` endpoint is how an API trigger starts a Claude Code cloud scheduled task on demand, through an HTTP POST with a bearer token. Scheduled tasks, which are in research preview, were previously called routines, and the API has kept that earlier name. It appears in the `/fire` endpoint path, in the endpoint's beta header, in the `type` of its response, and in the `<routine-fire-payload>` tag. The reference page for the endpoint carries the old name too, under the title "Trigger a routine through the API".